To expand what an application built on the Claude API can do for its developers and its end users, one option is to give it remote access to outside services and tools over the MCP protocol. Company-deployed servers supply this access, and developers reach them with Anthropic's MCP connector API. The name for these sources of added capability is remote MCP servers.